**Usage page in Claude Security Project settings**

Usage, found in a Claude Security Project's settings, shows what that Project costs, both for the month to date and per day. A Project is the unit of access control and billing in Claude Security and holds up to eight repositories. Scans are charged at direct token cost with no additional platform fee. Claude Security is a code scanning capability in Claude.ai, available as a beta feature to Claude Enterprise accounts.